**The "writing skills" skill is not a prerequisite**

A "writing skills" skill, meaning a Skill that teaches Claude how to author other Skills, is unnecessary when asking Claude for help with an Agent Skill. The same goes for a special system prompt. Claude models handle the Skill format and structure natively, so an ordinary request to create a Skill returns `SKILL.md` content that is properly structured, with appropriate frontmatter and body.